**I always write spaces as `+` in query strings. That's fine for a claude.ai/code/new prefill link too, right?**

Not for this link. When you build a `https://claude.ai/code/new` URL to prefill a new Claude Code session in the Claude mobile app, URL-encode every parameter value and write each space as `%20` instead of `+`.

A correctly encoded prompt looks like this:

```text
https://claude.ai/code/new?q=Find%20why%20the%20deploy%20failed
```

The encoding rule covers the values of all the parameters: `q` (or its alias `prompt`), `repo`, `branch`, `mode`, and `model`. If a script generates these links for you, check that its output uses `%20` for spaces before you share them.